**Service account email is unique and readable. Can I match on that alone when letting a Compute Engine VM call Claude through federation?**

Match the email together with the numeric ID. In an Anthropic federation rule for Workload Identity Federation, put the service account's full numeric unique ID in `claims.sub` and its address in `claims.email`. A Google identity token then has to match both values before it can be exchanged for a Claude API access token.

Email alone has a gap: someone could delete the service account and later create a new one with the same address. Google never reuses the unique ID, so an exact `sub` protects the rule in that case. Request the token from the metadata server with `format=full`, which makes it carry the `email` claim.